**Project tags and Project reporting in Anthropic Python SDK 2.20.0**

Project tags gained support in the Admin API with version 2.20.0 of the Anthropic Python SDK, dated 2026-12-10. The same release extended the usage and cost reports in two ways. The reports could now be filtered and grouped by claude.ai Project, and they could be filtered and grouped by Project tag. Python code that needs either dimension in a report depends on SDK 2.20.0 or later.